**Stream errors: crash or reconnect?**

*Python, Claude Managed Agents. My event stream raised `APIError` with status 200, which looks odd. When should the loop give up, and when should it reconnect?*

Status 200 is what an error event inside the stream carries, and the right response is to reconnect. Anthropic's reference tool loop (beta sessions API, Python 3.11+, `anthropic` 2.19.0+) raises only for a 4xx status other than 408, 409 or 429. Every other `APIError` leads to a new connection after a 1-second sleep, and a missing status code counts as 500.

```python
while True:
    try:
        async with await sessions.events.stream(session.id) as stream:
            ...  # read history, then handle streamed events
    except APIError as error:
        status = getattr(error, "status_code", None) or 500
        if 400 <= status < 500 and status not in (408, 409, 429):
            raise
    await asyncio.sleep(1)
```

`sessions` is `AsyncAnthropic(max_retries=10).beta.sessions`.